Two teachers at different schools use the same custom lesson-planning package on claude.ai. For one, its script pulls readings from a website. For the other, the download fails. The developer who wrote it suspects a bug in his script.

Settings may be the cause. The package is an Agent Skill, a bundle of instructions and optional scripts that Claude uses when a request calls for it. On claude.ai, network access for Agent Skills is not fixed: depending on user or admin settings, a Skill might have full access, partial access or none. The developer should ask which settings apply to each teacher before rewriting code, and should not assume that the Skill can reach the web on claude.ai. The support article "Create and edit files with Claude" gives more detail.